**A placeholder failure in the summary-indexing run**

The summary-indexing evaluation run of the July 2024 Claude Cookbook guide "Retrieval augmented generation" includes a generated answer that the judge, Claude 3.5 Sonnet, marked incorrect. Claude 3 Haiku handled generation in that run. The answer held placeholder text, [RESULT_ACCURACY], [RESULT_COST] and [RESULT_RESPONSE_TIME], where actual values belonged. It also described two metrics wrongly: it said "average time" for the reference's "95th percentile response time", and "total cost" for "cost per request routing".